**Claude already saw that "You should know" note, right? So I can just ask about it?**

It hasn't seen it. In Claude Code (v2.1.287 or later, with the built-in "You should know" mod on), the main agent never sees a note unless you send it using **Chat in main session**.

To get there, pick **Learn more** on the note. A short explanation opens beneath it with three choices of its own:

* **Understood** closes the explanation and marks the topic as known.
* **Chat in main session** quotes the note into your prompt input, where you can add a question and send it to Claude.
* **Dismiss** closes it and leaves the topic unmarked.

You choose by typing only the digit shown beside an option into an empty prompt input.